**Can my parser stop reading at `content_block_stop`?**

I wrote a small client for Claude Messages API streams that quits once the text block closes. A colleague says I'd miss refusals that way.

**Answer:** Your colleague is right, because the refusal information arrives after that event. A stream stopped by a safety classifier can end with these three events, in order:

1. `content_block_stop` closes the content block, for example `{"type":"content_block_stop","index":0}`.
2. `message_delta` carries `stop_reason` `"refusal"` together with `stop_details`, the object holding `category` and `explanation`.
3. `message_stop` ends the stream.

Keep reading through `message_stop` and inspect the `message_delta` on the way. There is no error event to alert you, so a client that exits early would treat the partial text as a complete answer.